**Troubleshooting: plan extraction returns `(None, None)` or the wrong text**

This entry covers the Python helpers that the Claude Cookbook chief of staff notebook (September 2025) uses to recover a plan from a Claude Agent SDK run in plan mode (`permission_mode="plan"`, which plans without executing).

*Every helper comes back empty.* `extract_plan_from_messages`, `extract_plan_from_write_tool` and `extract_plan_from_claude_dir` try `<plan>` tags first and use untagged content only when it is longer than `min_fallback_length` (500 characters unless changed). A short, untagged answer fails both tests. A tagged block of 200 characters or fewer is also rejected by default. Ask in the prompt for the entire plan inside `<plan> </plan>` tags.

*The directory helper finds nothing.* It looks for Markdown files in `~/.claude/plans`, Claude's internal plan directory, and it has three early exits: no directory, no `*.md` files, or a newest file older than `max_age_seconds`. That limit defaults to 300 seconds, so a call made ten minutes after the file was last modified returns nothing. Only the most recently modified file is read.

```python
claude_plans_dir = os.path.expanduser("~/.claude/plans")
if not os.path.exists(claude_plans_dir):
    return None, None
plan_files = sorted(
    glob_module.glob(os.path.join(claude_plans_dir, "*.md")),
    key=os.path.getmtime,
    reverse=True,
)
if not plan_files:
    return None, None
most_recent = plan_files[0]
file_age = datetime.now().timestamp() - os.path.getmtime(most_recent)
if file_age > max_age_seconds:
    return None, None
```

*The Write helper returns the wrong document.* It tests the captured Write contents one at a time and returns the first with a valid `<plan>` block or a length over the fallback. An untagged 800-character string captured early therefore wins over a tagged plan captured later.

```python
for content in write_contents:
    plan = extract_plan_from_xml(content)  # text inside <plan> tags, or None
    if plan:
        return plan, "Write tool capture"
    if content and len(content.strip()) > min_fallback_length:
        return content.strip(), "Write tool capture (no XML tags)"
return None, None
```